An entry in `subagents.predefined_agents` or `workflows.predefined_agents` holds an agent at a listed version in Claude Managed Agents (beta). These lists sit in one agent's configuration and name other agents. Updating a listed agent with `agents.update()` creates a new version of it, but the entry does not follow. It moves only when the agent that owns the list is itself updated and that update sends the list again, with the entry naming either the new version or no version.